**Comparing four tool groups in the Ticket Tailor plugin for Claude**

The Ticket Tailor plugin in the Claude marketplace lets event organisers work with a Ticket Tailor box office account. Its listed tools fall into groups by the object they act on, and the groups differ in the actions that their names show. The table compares four of them.

| Group | Create | Update | Delete | Get |
|---|---|---|---|---|
| Event occurrences | `event_occurrence_create` | `event_occurrence_update` | `event_occurrence_delete` | `event_occurrence_by_id_get`, `event_occurrences_get` |
| Discounts | `discount_create` | `discount_update` | `discount_delete` | `discount_by_id_get`, `discounts_get` |
| Bundles | `bundle_create` | `bundle_update` | `bundle_delete` | none listed |
| Check-ins | `check_in_create` | none listed | none listed | `check_ins_get` |

Occurrences and discounts follow the same five-tool pattern. Each has a create, an update and a delete tool, a get tool with `by_id` in its name, and a get tool with a plural name. Bundles have three listed tools, covering create, update and delete. Check-ins have two, one to create and one to get.

Checkout forms do not fit the table neatly, because their tools address two objects: the forms and the elements of the forms. The forms have `checkout_forms_get`. The elements have `checkout_form_elements_get`, `checkout_form_element_by_id_get` and `checkout_form_element_update`. Three of these four checkout form tools are get tools, and the one update tool is named for a form element rather than for a whole form.